**Projects in Claude for Government**

A project in Claude Desktop on Claude for Government lives on the user's own device, in the application data directory, together with the instructions, links, and folder references the user adds. Files added to it remain on local disk. No service-side project store exists, and the files are neither vectorized nor indexed: Claude opens them from disk with its file tools when it needs them. Content that Claude reads from them is treated like the rest of the conversation, passing through the Claude for Government service to the model endpoint in inference requests that are not retained.